No message to a vendor about a bill problem goes out until it has been approved. Claude's part is to write the draft when the issue is one only the vendor can answer, such as a charge for goods that were never delivered, a missing invoice or a quantity short. The related question of how disputes interact with a payment already scheduled is covered in `payment_run.md`. Both the approval rule and that reference file belong to the ap-processor skill in Anthropic's small-business plugin.